Some teams want Claude's PR Steward to begin unprompted even when a listed bot's pull request has GitHub's auto-merge enabled, which it otherwise declines to do. Opting in means that a fix may land unread unless your branch rules demand a review. Pull requests skipped before the change need a new push from the bot. The opt-in is one line in the default branch's `.claude/skills/steward/SKILL.md`, the `allow_auto_merge` key:

```yaml
steward:
  bot_authors: ["bot:renovate"]
  allow_auto_merge: true
```